**One forgotten worker and a revoked key**

Say five workers poll a self-hosted Claude Managed Agents server and only four have been restarted with a new environment key. Revoking the old key now would give the fifth a `401` error, and it would give up the session it was serving. Move that worker first. Next, look up the old key's ID, a value such as `etok_01AbCdEfGhIjKlMnOpQrStUv`, with the admin CLI's `list-keys`. Pass the ID as `-key-id` to `cma-server-admin revoke-key`:

```bash
echo "$ANTHROPIC_API_KEY" | ./cma-server-admin revoke-key \
  -base-url <server-address> -env <environment-id> -key-id <key-id> -key-file -
```